Lunchtime traffic at a food-truck ordering bot produced brief runs of rate limit errors. The contractor on call held the Developer role in the Claude Console. She needed to see when the errors clustered and what the rush was costing, and she had been building her own log spreadsheet for both.

Two Console updates in 2025 made the spreadsheet less necessary. On May 22, 2025, the Usage page gained minute and hour level granularity along with 429 error rates (429 is the `rate_limit_error` status). A short lunchtime spike could be examined at the minute level there.

The spending question was settled on June 23, 2025, when users with the Developer role gained access to the Cost page. Before that date, the Developer role allowed access to the Usage page but not the Cost page.